Cursor-based pagination lets the Claude Code Analytics API handle large datasets in a stable way. The cursor is an opaque token taken from a response's `next_page` field. A follow-up request keeps the same `starting_at` date and sends that token as `page`:

```text
First:  /v1/organizations/usage_report/claude_code?starting_at=2025-09-08&limit=20
Next:   /v1/organizations/usage_report/claude_code?starting_at=2025-09-08&page=page_MjAyNS0wNS0xNFQwMDowMDowMFo=
```

Here `limit=20` sets the number of records on the first page.